Wanting a tidy, memorable address, a network engineer named Tomas created an agency-run alias for the Claude for Government host and put it in the Claude Desktop device profile. Now sign-in fails the instant anyone chooses **Sign in with your organization**, and some screens say **This server isn't set up for sign-in**.

He checks `main.log`, the app's log file, and finds a line saying that an address "must be same-origin" as the configured host. That combination means `bootstrapUrl`, the key that tells Claude Desktop where to reach Claude for Government, points at an alias the agency operates instead of the host provided to the agency.

The remedy is to drop the alias. Tomas sets `bootstrapUrl` to use the provided host, exactly as provided, and redeploys the profile. Users then fully quit Claude Desktop and reopen it before trying to sign in.